**Q: I thought skill scanning in Claude Desktop only looked at skills, and that a skill with a Word or Excel file in it couldn't be saved. Is that still so?**

Both points are out of date. Two December 2026 releases changed the `skillScanningEnabled` managed configuration key.

In Claude Desktop v20.3155.1 (2026-12-24), it became possible to save a skill that contains Office files, most kinds of programs, or most archives other than .zip. Such a skill is saved with a caution. The change covered most kinds of programs and archives, not all of them.

In Claude Desktop v20.10192.0 (2026-12-29), `skillScanningEnabled` began to also scan plugins that people upload, so the scan is no longer limited to skills.